A client built as `new Anthropic({ apiKey, credentials })` worked in v0 of `@anthropic-ai/sdk`, the Claude API TypeScript SDK, by sending the key and disregarding `credentials`. Version 1 refuses the combination. Keep just the option you intend, as in `new Anthropic({ credentials })`. The limit applies across `apiKey`, `authToken`, `credentials`, `config` and `profile`, both at construction and within a single `withOptions()` call, and options left `null` or `undefined` are exempt. Passing more than one produces a `TypeError`.